`client.Beta.MemoryStores.Memories` is the beta sub-service in the Anthropic Go SDK for the individual memories inside a memory store. It provides five methods: `New`, `Get`, `Update`, `List` and `Delete`. `New` sends POST /v1/memory_stores/{memory_store_id}/memories and `List` sends GET to that path, and both take the `memoryStoreID`. The remaining three take the `memoryID` and a params struct.

```go
client.Beta.MemoryStores.Memories.New(ctx context.Context, memoryStoreID string, params anthropic.BetaMemoryStoreMemoryNewParams) (*anthropic.BetaManagedAgentsMemory, error)

client.Beta.MemoryStores.Memories.Get(ctx context.Context, memoryID string, params anthropic.BetaMemoryStoreMemoryGetParams) (*anthropic.BetaManagedAgentsMemory, error)
```